**Recording what a subagent ran**

A subagent in the Claude Agent SDK works in a context separate from the main agent's, yet its actions can still leave a record. Hooks, which execute deterministically before or after tool calls, capture them. The Claude Cookbook's Python chief of staff agent demonstrates this with its financial-analyst subagent. That subagent may run `hiring_impact.py` to determine the impact of hiring engineers, and when it does, a hook configured in `.claude/settings.local.json` logs the call. The entry is found in `chief_of_staff_agent/audit/tool_usage_log.json`.